The quote for tuning a Claude-powered gym workout planner made its owner hesitate. One engineer's quiet fix was a script that would pick a different half of the test cases each round without telling anyone.

That shortcut breaks a default of the eval hill-climb, the loop of changing an app and rerunning a fixed eval: every round runs the same set of cases, and the set is never silently subsetted to fit a budget. The sanctioned ways to spend less are put to the owner as options. The team can plan fewer rounds, run fewer reps (repetitions of the set), or have a cheaper judge model do the grading. Trimming to the discriminating cases is a further option. Whichever lever the owner picks, the same-set default still holds inside the loop.